Before an SEO (search engine optimization) audit begins, Claude is instructed to gather the site's URL or domain and the type of audit wanted, along with two optional items: keywords or topics the user is targeting and competitors to compare against. In keyword research mode, a topic or keyword can stand in for the site address. When inputs are missing, the instruction is to ask before going further. These rules belong to the `/seo-audit` skill of the Marketing plugin in Anthropic's anthropics/knowledge-work-plugins repository.